**Is mounting a GitHub repo all a Claude Managed Agent needs to open pull requests for me? I'm new to this.**

Mounting alone won't do it. The `github_repository` session resource gives the agent the cloned files and git access, so it can edit, commit and push a branch using `bash`. Generating a pull request additionally needs GitHub MCP server access, meaning the agent is connected to GitHub's MCP server and can call its `create_pull_request` tool.

In practice you declare the server in the agent's `mcp_servers` (URL `https://api.githubcopilot.com/mcp/`), add an `mcp_toolset` entry for it in `tools`, and attach a vault holding the GitHub MCP OAuth credential through `vault_ids` when creating the session. A fine-grained repo token also needs `Contents: Read and write` for the push.